A sales engineer lands in an unfamiliar city on a Thursday night and wants to attend Friday prayers near the hotel. He knows no one there and has no wish to sign up for another service just to check a time.

Masjidbox, a plugin listed in the Claude marketplace, covers this need. It finds a masjid, meaning a mosque, either by name or near a place, so the hotel's location is enough to start from. Once a masjid is found, the plugin reads its prayer times, its jumu'ah times, its details, or the donation campaign it runs.

No account is needed, and Masjidbox is read-only: it looks information up and changes nothing. The plugin is added from its marketplace listing, which offers an "Add to Claude" link.